**From XML subtasks to Python dictionaries**

XML is reliable to parse and friendly to language models, so the Claude Cookbook orchestrator-workers recipe of December 19, 2024 has its planning LLM describe subtasks in `<task>` blocks holding `<type>` and `<description>`. Each block becomes a dictionary as the text is scanned one line at a time. Blocks lacking a description never reach the list, while a missing type is filled in as `"default"`. The function responsible is `parse_tasks()`.

```python
tasks_xml = extract_xml(orchestrator_response, "tasks")
tasks = parse_tasks(tasks_xml)
```